A freelance web developer has just installed Claude Code on a small ARM Linux box that she uses as a build machine. The installer finished, but typing `claude` produces a complaint that the shared library `ld-linux-aarch64.so.1` can't be found. Her colleague on an x64 server sees a similar message:

```text
Error loading shared library ld-linux-x86-64.so.2: No such file or directory
```

On Linux, Claude Code comes in two binary variants, one for systems that use glibc as their C library (libc) and one for systems that use musl. Errors about missing shared libraries such as `ld-linux-x86-64.so.2` or `ld-linux-aarch64.so.1` after installation suggest that the installer may have downloaded the variant that doesn't match the machine. Her next move is to find out which libc the system uses, by running `ldd --version 2>&1 | head -1`, and then replace the installation with the matching variant.